While testing a remote-inspection tool for a construction firm, Priya notices her own face among the other participants. She wants that list to hold only other people.

The Zoom plugin's video-sdk/windows skill, which covers the Zoom Video SDK for Windows, says the current user must always be excluded from remote subscriptions. In the `onUserJoin` callback, the app fetches its own user object, walks the list with `GetCount()` and `GetItem(i)`, and subscribes only when the entry is someone else:

```cpp
void onUserJoin(IZoomVideoSDKUserHelper*,
                IVideoSDKVector<IZoomVideoSDKUser*>* userList) override {
    IZoomVideoSDKUser* myself = sdk->getSessionInfo()->getMyself();

    for (int i = 0; i < userList->GetCount(); i++) {
        IZoomVideoSDKUser* user = userList->GetItem(i);
        if (user != myself) {
            SubscribeToUser(user);
        }
    }
}
```

Here `SubscribeToUser` is a helper that attaches the user's video canvas to a window. The skill traces "Seeing self in remote list" to a missing `if (user != myself)` check.